**We run Claude Code with `OTEL_LOG_USER_PROMPTS=1`, and I delete `prompt` in one OpenTelemetry Collector pipeline, yet the text still comes through. What did I miss?**

Claude Code's `user_prompt` events put the prompt text in two attributes, `prompt` and `prompt_text`, so deleting only the first leaves the second in place. Define an `attributes` processor that deletes both:

```yaml
processors:
  attributes/drop-prompt-text:
    actions:
      - key: prompt
        action: delete
      - key: prompt_text
        action: delete
```

Defining the processor is not enough on its own. It acts only in the pipelines that list it, so add `attributes/drop-prompt-text` to each pipeline where the text should be removed. With tracing on, the `claude_code.interaction` span also carries the prompt text in a differently named attribute, `user_prompt`, which this rule doesn't name.